**Once reviewers have accepted or rejected rows from clinical-note-extract, is there any use for those decisions?**

There is, and the skill tells Claude to keep them. The instruction in the clinical-note-extract skill, part of the healthcare plugin in Anthropic's anthropics/healthcare repository, applies when the skill is running inside a pipeline that captures accept/reject decisions. In that case Claude is to preserve them, because they are the gold labels for evaluating and improving the skill. A gold label here is a reviewer's verdict on a row of the review table, which has one row per schema variable. The condition is part of the rule: it concerns pipelines that capture those verdicts.